**Claude Opus 5.6 on Amazon Bedrock: which model ID?**

Use this one:

```text
global.anthropic.claude-opus-5-6
```

It is the ID for the `bedrock-runtime` endpoint, which covers the `InvokeModel` and `Converse` APIs. It differs from the plain `claude-opus-5-6` that the Claude API takes, so code ported from the Claude API to Amazon Bedrock needs the longer form. Take care not to confuse Amazon Bedrock with Claude Platform on AWS, which uses `claude-opus-5-6` without any prefix. If your code calls Bedrock's other endpoint, `bedrock-mantle`, look at that endpoint's list of supported models before assuming Claude Opus 5.6 is available there.